When agents handle data for different clients, complete session isolation ensures that they never intersect, according to Anthropic's financial services guide. Permissions can also be managed automatically and in line with an institution's access controls, through integration with its existing identity providers. The guide attributes both properties to Amazon Bedrock AgentCore, which provides services and tools for running agents in production.